Discarding the returned message is fine in Go code that gets structured outputs from Claude through a struct, since the data arrives elsewhere: the Claude Go SDK unmarshals the JSON reply into the variable you declared. The error value does need checking before you read that variable. This beta behavior comes from giving the variable's address to `Schema` in `anthropic.BetaJSONOutputFormatParam`, wrapped in `anthropic.BetaOutputConfigParam`.

```go
type ContactInfo struct {
	Email string `json:"email"`
}

var contact ContactInfo
_, err := client.Beta.Messages.New(context.Background(), anthropic.BetaMessageNewParams{
	Model:     anthropic.ModelClaudeOpus5_6,
	MaxTokens: 1024,
	Messages: []anthropic.BetaMessageParam{
		anthropic.NewBetaUserMessage(anthropic.NewBetaTextBlock("Reach Ana at ana@example.com.")),
	},
	OutputConfig: anthropic.BetaOutputConfigParam{
		Format: anthropic.BetaJSONOutputFormatParam{Schema: &contact},
	},
})
if err != nil {
	panic(err)
}
fmt.Println(contact.Email)
```